A game studio generates quest dialogue with Claude and plans to upgrade to Claude Opus 5.6. Its developer expected to change the model ID and be finished, but a setup step about keeping data stands in the way. The studio uses Claude Models on Google Cloud (Google managed), which Google operates within Agent Platform.

Claude Opus 5.6 belongs to a group called Covered Models, which require 30-day data retention unless the customer qualifies to use them with zero data retention. The account team is who to ask about qualifying.

How the requirement is met depends on the model. For Claude Opus 5.6, the studio turns on data sharing, a setting that gives Anthropic access to prompts to that model and its responses. For another Covered Model, the developer opens that model's page from Google Cloud's "Anthropic's Claude on Google Cloud models" page and follows the steps to enable it.